Tomás, a backend developer at an insurance company, added two fields to the JSON that his team's configuration endpoint returns to Claude Desktop: one pointing at a script for request headers, one meant to suppress the approval dialog. Neither had any effect on test laptops.

Both fields are keys that a bootstrap server, the HTTPS endpoint that serves per-user configuration, cannot deliver. `bootstrapHeadersHelper` (since version 1.32885.1) and `trustBootstrapDelivery` (since version 1.26832.0) are labeled MDM only. Claude Desktop reads them from an MDM profile or from the local configuration file, and it ignores them when they arrive in the server's response.

The fix is to take both keys out of the response and ask the device management team to put them in the profile, next to `bootstrapUrl`, or to set them in the local configuration file.